Two teams calling the same Claude model can face different retirement deadlines. A team on Amazon Bedrock or Claude Models on Google Cloud (Google managed) follows a schedule set by the partner running that platform, where status and dates can differ from Anthropic's. A team on the Claude API, Microsoft Foundry, Claude Platform on AWS or Claude Models on Google Cloud (Anthropic managed) follows the dates Anthropic publishes, including any date listed separately under one platform's name. The first group is called partner-operated platforms and the second Anthropic-operated platforms.